User profile deletion is one of the ways a platform can end Anthropic's Enterprise Frontier Safeguards (EFS) for a customer that it serves. The user profile is the record on which the platform reads that customer's approval status, in the `programs.efs` field (`Programs.Efs` in C# and Go). Deletion sits beside two other offboarding actions, which are moving the customer's traffic off EFS and removing the eligibility mark.